Option B of the "Picking the Right Model" live exercise at Code with Claude serves people without an eval of their own, using Sierra's tau2-bench (airline domain) as a stand-in. Installation starts by pasting this into Claude Code in the workshop folder:

> Read TAU_BENCH_SETUP.md and follow the instructions in the file.

Once the smoke test passes, they `cd tau2-bench`, open Claude Code there and paste:

> Use the eval-audit-and-sweep skill. Skip the audit for now and do a sweep for this eval (taubench airline).